`.default_header("anthropic-version", "bedrock-2023-05-31")` is the extra builder call that Anthropic's Rust SDK requires for Claude models numbered 4.6 or lower on Amazon Bedrock. With bearer token authentication, it joins `.auth(...)` and `.region(...)` on the builder:

```rust
let client = bedrock::ClientBuilder::from_env()
    .auth(bedrock::Auth::ApiKey("your-bearer-token".into()))
    .region("us-west-2")
    .default_header("anthropic-version", "bedrock-2023-05-31")
    .build()?;
```

The finished client sends a `MessageCreateParams` value named `params` with `client.messages().create(params).await?`.